**Q: I'm new to Claude Code's agent view. I pressed shift+enter in the box where you dispatch a task and just got a new line. What key sends it and takes me into the session?**

Use ctrl+enter. Claude Code 2.1.248 changed the key bindings in the agent view's dispatch input. Since that version, shift+enter inserts a newline, which matches how the key combination behaves in the regular prompt, so what you saw is the intended behavior. The shortcut that dispatches and attaches is now ctrl+enter. In practice you can write a multi-line task with shift+enter between the lines, then press ctrl+enter to dispatch it and attach.